Priya runs patent intake at a networking company with a fixed filing budget. An engineer's disclosure looks new, non-obvious and undisclosed, yet she doubts it is something her company would ever want to own. The legal tests alone cannot settle that.

The `/ip-legal:invention-intake` skill, part of the ip-legal plugin in Anthropic's claude-for-legal repository, addresses this in the sixth of its six screens, strategic value. Screen 6 asks whether the invention aligns with the company's patent strategy as recorded in the practice profile, the configuration that the plugin's cold-start interview writes. This is the point where the screen becomes company-specific rather than doctrinal. In the memo, the strategic value row gets a ✓, 🟡 or 🔴 verdict with one-line reasoning referenced to the profile, so Priya sees the invention measured against her own company's strategy.